**Questions and answers on "How Anthropic enables self-service data analytics with Claude"**

**Who wrote it, and when?**
Josh Cherry, Clement Peng, Johanne Jiao, Justin Leder and Chen Chang wrote the article, which Anthropic published under its Claude Code product on June 3, 2026.

**Where did its recommendations come from?**
The authors met with dozens of Anthropic's top Claude Code users and saw myriad design patterns for analytics agents. From that experience they cultivated best practices for other data teams working with LLMs.

**What does it say goes wrong with traditional self-service analytics?**
It describes two approaches. Exposing wide, denormalized tables often results in overlapping views whose definitions diverge as the business scales, and it does little for employees who don't want to learn SQL. Building ringfenced environments often leaves the long tail of business questions unanswered and bloats metrics and dashboards as teams silo their work.

**How do analytics agents differ from coding agents?**
Under the heading "Data is not software," the authors describe coding as an open-ended solution space where model creativity is rewarded and where documentation and tests guard naturally against hallucination. An analytics question often has only a single correct answer using a single correct source, and its correctness cannot be proven deterministically.

**What matters most for accuracy?**
The authors point to strong data foundations, which include a warehouse's data models, transforms, tests and tables plus their descriptive metadata.

**Do agents make conventional data engineering obsolete?**
They do not, according to the article. Dimensional modeling, shift-left testing, and checks for freshness and completeness on critical pipelines all still apply.